Quitting Claude Code does not end a long job that a remote MCP server is running as a task. The job keeps going, and the user reconnects to it by resuming that same session. This behavior is described for tasks on remote servers and belongs to MCP tasks, the Claude Code public beta announced on Nov 6, 2026.